**Can a Claude Code status line show prompt cache stats? What's in there?**

Yes, with Claude Code v2.1.251 or later. The JSON your status line command reads from stdin includes a `prompt_cache` object with the session's prompt cache statistics for the main conversation. The object is missing until the main conversation gets its first API response, so a fresh session has nothing to show yet.

Once present, it contains `warm`, `caching_observed`, `ttl` (a value like `"1h"`), `expires_at`, `requests`, `misses`, `expected_rebuilds`, `hit_ratio`, `cache_write_tokens`, `miss_recache_tokens`, `last_miss_at`, `last_miss_cause`, `miss_causes` and `recache_tokens_if_cold`.

To print the hit ratio and stay silent while the object is absent:

```bash
jq -r '.prompt_cache.hit_ratio // empty'
```